When an employee leaves the architecture firm where Samir handles IT, an offboarding script is supposed to take them out of the firm's Anthropic organization. His first draft called `client.organization.users.delete`, and the compiler rejected it.

In the Anthropic TypeScript SDK the method is named `remove`. `client.organization.users.remove(userID)` sends DELETE /v1/organizations/users/{user_id} and returns `UserRemoveResponse`. The same resource offers three more methods. `retrieve(userID)` sends GET /v1/organizations/users/{user_id} and `update(userID, { ...params })` sends POST to that path, each returning an `OrganizationUser`. `list({ ...params })` sends GET /v1/organizations/users and returns `OrganizationUsersPage`. There is no create method under `client.organization.users`.

```ts
const users = client.organization.users;

const page = await users.list({ ...listParams });
const user = await users.retrieve(userID);
const updated = await users.update(userID, { ...params });
const removed = await users.remove(userID);
```